The 200 response of the beta Update a Memory endpoint in the Claude API on Amazon Bedrock is a JSON object describing the updated memory. It has ten fields: `id`, `content_sha256`, `content_size_bytes`, `created_at`, `memory_store_id`, `memory_version_id`, `path`, `type`, `updated_at` and `content`. The `type` field has the value `"memory"`, and `content` is `null` under the `basic` view that updates use by default.

```json
{
  "id": "id",
  "content_sha256": "content_sha256",
  "content_size_bytes": 0,
  "created_at": "2019-12-27T18:11:19.117Z",
  "memory_store_id": "memory_store_id",
  "memory_version_id": "memory_version_id",
  "path": "path",
  "type": "memory",
  "updated_at": "2019-12-27T18:11:19.117Z",
  "content": "content"
}
```